"What's blocking the release?" never mentions Jira, yet with a Jira server attached it leads `claude-opus-5-6` to call a tool, just as the direct "search Jira for open bugs" does. In both cases the request corresponds to a tool's described capability, implicitly in the first and explicitly in the second. The readiness to make such calls can be adjusted in the system prompt. This is how tool use works for Model Context Protocol servers attached through the Messages API's beta MCP connector.